A museum researcher wants several AI agents to investigate the history of a collection together, with none of them acting as the boss. She asks her developer how they would know what the others are doing, and how the work would start and stop.

The arrangement is called shared state in Anthropic's April 10, 2026 post "Multi-agent coordination patterns." It has no central coordinator. Agents operate autonomously, reading from and writing to a persistent store, which can be a shared database, file system or document. Each one checks the store for relevant information, acts on what it finds, and writes its findings back.

Work typically begins when an initialization step seeds the store with a question or dataset. It ends when a termination condition is met: a time limit, a convergence threshold, or a designated agent determining that the store contains a sufficient answer.